**Writing raw HTTP calls, no SDK. Is an ordinary request to `/v1/memory_stores/...` enough, or does it need something extra?**

It needs a beta header. Claude Managed Agents memory stores, which let an agent keep information from one session to the next, are in beta. Beta headers are how Claude Platform gives access to experimental features and new model capabilities before they become part of the standard API.

The value depends on the platform. Use `agent-memory-2026-07-22` on the Claude API, Claude Platform on AWS, and Claude Models on Google Cloud (Anthropic managed); on those three, including `managed-agents-2026-04-01` on the same memory store call returns a 400 error. Use `managed-agents-2026-04-01` on Amazon Bedrock. Session endpoints, including attaching a memory store to a session, take `managed-agents-2026-04-01`.